A second axis, a highlighted series and a label on a dark bar are examples of cases where a chart's labels may depart from the rest of the deck. Otherwise, axis and data labels should share color, font and size across all charts. Titles follow similar logic: top-titled content slides match in position, font, size and alignment, while another slide type, like a section divider, may place its title elsewhere. This consistency guidance for Claude is in the `pptx` skill of Anthropic's anthropics/skills GitHub repository.